The Claude Agent SDK, a collection of tools for building agents on top of Claude Code, came to OffDeal's attention through an early blog post. The investment bank had been investigating custom compaction, auto-summarization and structured note-taking to handle large deal context. CEO Ori Eldarov reasoned: "It seems like this is a solved problem with coding when you're traversing super large codebases. How different is really traversing a bunch of files on different buyers from that?" The SDK's built-in context management, including subagent orchestration and automatic compaction, let the team drop its workarounds and concentrate on banking workflows.